The `anthropic-version` and `anthropic-beta` headers work on Claude Models on Google Cloud (Anthropic managed) as they do on the Claude API, and so do request bodies, streaming and responses. This Anthropic-operated service, reached through a Google Cloud project, also shares the Claude API's model IDs: `claude-opus-5-6` and `claude-sonnet-5-6` are written plainly, with no prefix and no `@` date separator. The URL does not carry over. Requests go to the host `claude.googleapis.com`, and feature availability has to be checked feature by feature.